Promoted into management five years ago, a former backend developer now spends her days in meetings and review queues. She misses writing software and wonders whether AI tools push leaders further from the code or bring them back to it.

At Mercado Libre they brought many back, according to Anthropic's case study on the company's rollout of Claude Code. As Claude came to write much of the code, the change reshaped Mercado Libre's development team, with 30% of managerial roles contributing code again. The case study also describes the effect on experienced engineers in a quote: "Productivity gains with AI have put our most senior engineers back to building code, not just reviewing it." The 30% figure refers to managerial roles, while the quote concerns the company's most senior engineers.